# Code review: MCP and permission settings for a shared Claude Code repository

A pull request adds an MCP (Model Context Protocol) server to `.mcp.json`, approves that server in a committed `.claude/settings.json`, and sets a permission mode. The reviewer left three comments.

**Comment 1: the server entry lacks a type.** The submitted entry:

```json
{ "url": "https://example.com/mcp" }
```

An entry with `url` and no `type` produces an error. Older Claude Code releases reported it as "command: expected string", which was misleading. Version 2.1.202 (July 6, 2026) replaced that with a clearer message suggesting `"type": "http"`. Suggested fix:

```json
{ "type": "http", "url": "https://example.com/mcp" }
```

**Comment 2: do not count on the committed approval when listing servers.** The PR description says teammates can clone the repository and check the server with `claude mcp list`. A security change in Claude Code 2.1.196 (June 29, 2026) stopped `claude mcp list` and `claude mcp get` from spawning `.mcp.json` servers that a repository had self-approved through a committed `.claude/settings.json`. Untrusted workspaces showed `⏸ Pending approval` instead. Please tell teammates to expect that status.

**Comment 3: the mode value is valid.** The settings include this line:

```json
"defaultMode": "manual"
```

Version 2.1.200 (July 3, 2026) renamed the "default" permission mode to "Manual" in the CLI, `--help`, VS Code and JetBrains. It accepted `manual` alongside `default`, so either spelling worked from that release. The command-line equivalent is:

```bash
claude --permission-mode manual
```